Claude Academy's forecast scenarios use case is a financial planning workflow for Claude. Claude pulls the latest actuals (the results that just closed) into a driver model and extends that model through the next four quarters. It then runs three cases, base, upside and downside, and lists for each one the assumptions it changed and by how much. The final deliverable is a one-page memo, written in plain English for a leadership review, that explains what drives the difference between the three cases.